**Q: hourly agent schedule, Kubernetes, self-hosted Claude Managed Agents. how much disk should I expect it to eat?**

At the default size, 240 GiB a day. A scheduled deployment starts a new session for every run, and the server doesn't archive the sessions of finished runs. On Kubernetes, each of those sessions keeps a 10 GiB volume unless you change `sandbox.workspace.size`. An hourly schedule leaves 24 such volumes a day, which is where 240 GiB comes from.

The total keeps growing until you free the sessions' volumes. Changing `sandbox.workspace.size` changes how much each session holds, but finished sessions still keep their volumes until you free them.